# Briefing: the webinar "Getting Started with Claude Design"

**What it is.** "Getting Started with Claude Design" is an Anthropic webinar offered on demand. Its subject is Claude Design, the Anthropic product for making decks, one-pagers, prototypes and similar visual deliverables.

**Who speaks.** The featured speakers are Dan Gearhardt, VP of Transformation at SimpliSafe, and Katie Hill, who works in Product Marketing at Anthropic.

**What it teaches.** Three topics are listed for the session.

1. *When to use Claude Design.* The webinar explains where Claude Design beats a general chat tool for decks, one-pagers, social graphics and mockups. It also covers where Claude Design does not beat a general chat tool.
2. *How to import your design system.* Anthropic calls this the one setup step that keeps every deck, doc and graphic on brand without a designer being involved.
3. *How to go from brief to final export.* A live workflow starts from an outline and ends in PowerPoint, Google Slides or whichever tool the user chooses.

**Who has access to the product.** According to the webinar's page, anyone whose organization has Claude Enterprise already has Claude Design, so Enterprise teams watching the session are learning about something already available to them.